An operations engineer at an architecture studio wants every new project to get its own Zoom chat room automatically. Her script reads the existing rooms without trouble, but each attempt to make a new one fails, and she sees nothing wrong in her code.

The cause may lie in how the Zoom account is administered. The team-chat skill of the Zoom plugin, a Claude plugin in the partner-built section of Anthropic's knowledge-work-plugins GitHub repository, warns that admin policies may prevent channel creation through the Zoom Team Chat API. The skill counts creating channels as a typical use case only where the API and account policy support it.

Before rewriting the script, she should ask the studio's Zoom administrator whether policy allows channels to be created. If it doesn't, the skill's other typical use case is listing the channels a user can see so the user picks a destination.